`COOKBOOK_RECORDS_DIR` tells the knowledge-wiki quickstart (anthropics/claude-quickstarts) to keep its run records somewhere lasting. Without it, the records go to a new folder under the system's temporary directory, which on Linux is `/tmp/knowledge_wiki-<uid>/runs/`. That folder is readable only by the user, and most systems clear it when the machine restarts.